**Where do the Zoom Tasks endpoints in Anthropic's Zoom plugin come from? Did someone write that list by hand?**

The list is generated. The partner-built Zoom plugin in Anthropic's knowledge-work-plugins GitHub repository includes a reference file at `skills/rest-api/references/tasks.md`, which calls itself the authoritative endpoint inventory for Zoom Tasks. That file mirrors the official Zoom API Hub OpenAPI document for the Tasks product area. OpenAPI is the machine-readable format in which Zoom publishes that endpoint description, and the HTTP methods and paths in the plugin's file are produced from the document's `paths` object.